Priya, a pharmacology technician, asked Claude for tables in one chat and got ordinary paragraphs in the next. Her instinct is to search forums for a fix.

With an AI such as Claude, the best first troubleshooting step is to tell it what problem she is having and ask it to help solve it. She can send this in the chat where things went wrong:

```
In a different chat, I asked you to answer all my questions in the form of a table, but you did not do that here. What would I have to do for you to answer all my questions as tables in the future? Give me a step-by-step guide.
```

Claude will probably tell her to go to Settings and add the request as a standing instruction. If the steps confuse her, she asks Claude again.